A crochet-pattern generator needs every reply to open with the words "Row 1:", so its developer, Bettina, writes those words into the last message as though Claude had already begun answering. The patterns still arrive and the Claude API reports nothing wrong, but the reasoning her app used to show beside each pattern is gone.

That trick is a prefill: an assistant message at the end of the request that Claude continues. Bettina's requests also turn on extended thinking, the deprecated setting that gives Claude a fixed reasoning budget through `budget_tokens`. The two don't combine. The prefilled text makes the assistant turn in progress start with something other than a thinking block, and in that case the Claude API serves the request with thinking off and raises no error. To get thinking back, Bettina has to stop ending the request with a prefill.